**Reviewing a pull request that forks our session-creation code**

*A colleague added separate "cloud" and "self-hosted" branches for attaching memory stores to Claude Managed Agents sessions. Is that split necessary?*

For the memory stores, no. Both environment types attach them the same way: you list the stores in `resources` when creating the session (`Resources` in the C# and Go SDKs), and a session takes at most 8. The real difference shows up at run time, in who puts the files in place. In a cloud environment, Anthropic's infrastructure does that. In a self-hosted environment, your own worker downloads each store into the sandbox and syncs the agent's changes back to the store. The effort belongs in worker and host setup, not in the attachment code. The feature is in beta on the Claude API.